**The `/api/hello` request from Claude apps gateway hosts before v2.1.227**

`/api/hello` was the target of one `HEAD` request that the Claude apps gateway host process, the Claude Code CLI, sent at boot before Claude Code v2.1.227. The request carried no body and no credentials. It went to `https://api.anthropic.com`, or to `ANTHROPIC_BASE_URL` when the environment set that variable. The host process skipped it when the environment set a proxy variable such as `HTTPS_PROXY` or an mTLS client certificate. Because the response was ignored, blocking the request at the egress firewall didn't affect the gateway.